The `description` and `title` fields of the Compliance API's `claude_artifact_published` activity are no longer populated in results from GET `/v1/compliance/activities`. `description` corresponds to the gallery-card description supplied at publish time, which is intentionally omitted from the feed. `title` is deprecated; an artifact's title has to be looked up elsewhere, through List Code Artifacts for Code Artifacts or Get artifact metadata for other artifacts.